**Versions needed for mod drawings in the Claude Code VS Code extension**

Version 2.1.299 is the first release of the Claude Code VS Code extension whose chat panel shows what a mod draws. The minimum rises to 2.1.304 for sessions that don't fetch feature flags, and a session on Amazon Bedrock is one example. A user on Bedrock with 2.1.300 is therefore below the required version. Once the panel does draw, a mod's JavaScript `ui.render` hook, which returns what to show at each render site, can tell that it's running for the panel by checking `e.surface === 'vscode'`.